The plan mode play in Anthropic's "The AI-native SDLC playbook," where an engineer approves a written plan (plan.md) in Claude Code before implementation, has four measures. The two leading indicators are the share of changes that merge from the first implementation pass and the time from plan approval to merged PR. The two lagging indicators are rework cycles per change, taken from PR metadata, and how often the merged diff still matches the committed plan.md.